A code review bot for an indie game studio needs files laid out in the same folders as the repository, so the structure makes sense to the agent. The developer has sketched a setup step that builds each folder before any file is attached.

That step can be dropped. When Claude Managed Agents (beta) mounts a file in a session's sandbox, parent directories in its `mount_path`, the location requested for the file, are created automatically. These Python entries for the session's `resources` array are enough:

```python
resources = [
    {"type": "file", "file_id": "file_ghi789", "mount_path": "/src/main.py"},
    {"type": "file", "file_id": "file_def456", "mount_path": "/config/levels.json"},
]
```

The `src` and `config` folders come into being under the uploads directory, so the agent reads `/mnt/session/uploads/src/main.py` and `/mnt/session/uploads/config/levels.json`.